**Q: I want a script to run when I open Claude Code and another when I'm done. Does picking up an old conversation count as opening?**

It does. The two Claude Code hook events you want are `SessionStart` and `SessionEnd`, where a hook is a handler that Claude Code executes automatically at a lifecycle point. `SessionStart` fires when a session begins and also when a session resumes, so returning to an earlier session triggers it too. `SessionEnd` fires when a session terminates.

Both are per-session events, which means they are not tied to individual prompts or tool calls. Since resuming fires `SessionStart`, write that script so it is safe to run on a session that already has history.